**Is there some way to let Claude work with Azure? I looked around and found something called Azure MCP Server, but I'm not sure whether it's the thing I want.**

Azure MCP Server is a plugin listed in the Claude marketplace on claude.com, and it can be added to Claude from its listing with the "Add to Claude" option. Its listing describes it as providing "Model Context Protocol (MCP) integration and tooling for Azure." MCP, the Model Context Protocol, is the specification that the plugin implements to connect AI agents with Azure services. So if the goal is giving Claude MCP tools for Azure, this plugin is the marketplace entry that offers them.